**List Academy Enrollments (Claude API)**

List Academy Enrollments is an endpoint of the Claude API that returns the Academy Enrollments belonging to the members of an organization. It is called with the HTTP method GET at the following path:

```
GET /v1/organizations/academy/enrollments
```

An Academy Enrollment is a record of how far a member has come in a Claude Academy course. Anthropic documents the endpoint on the Academy page, which sits in the beta organization section of the Claude API reference.